`thinking={"type": "disabled"}` turns thinking off on Claude Opus 5, but the Claude API accepts it only when effort is `high` or lower. Effort is the level set in `output_config.effort`. Pairing disabled thinking with `xhigh` or `max` returns a 400. These Python arguments form an accepted combination on Claude Opus 5:

```python
thinking={"type": "disabled"},
output_config={"effort": "high"},
```